While drawing an architecture diagram for a bike-share company's station-rebalancing agent, a developer can't decide whether the box labeled "conversation history" belongs on her company's side or on Anthropic's.

In Claude Managed Agents, that history is called the session transcript, and its place depends on who runs the service. With self-hosted Claude Managed Agents, where you run the server, its database, and the sandboxes, you store each transcript yourself. Her diagram still needs an outbound arrow, because every model call carries the conversation so far to the inference provider, the service that answers the server's model calls.

If Anthropic runs Managed Agents, the box moves to Anthropic's side. Anthropic stores the transcripts until you delete them, and a legacy zero data retention (Legacy ZDR) arrangement doesn't cover them. Access to the self-hosted version is requested through your Anthropic account team.